# Worked example: an interrupted setup of the ai-governance-legal plugin

Suppose an in-house lawyer runs `/ai-governance-legal:cold-start-interview`, the setup skill of Anthropic's `ai-governance-legal` plugin, and has to leave partway through. The skill's instructions cover each moment.

**A name from earlier.** The lawyer mentioned her company before starting setup. Claude is told to ask before using it, since the professional profile is built fresh from typed answers and explicitly shared documents. Personal Claude history, unrelated conversations, prior sessions, user memory and the home-directory CLAUDE.md are all off the list of inputs.

**A long question.** One topic has 5 subparts. The skill counts that as 5 questions against a limit of 2-3 answerable prompts per turn, so it cannot go out in one turn. The test is whether she can answer without scrolling, and tap-through questions are preferred where possible.

**A missing document.** Claude requests a prior impact assessment and waits. She can paste the contents, share a file path or say "skip for now." She skips, and the gap is to be flagged in her practice profile. For a question needing a typed reply, Claude would say so and wait in the same way.

**The interruption.** She says "let me come back to this"; "pause" or "stop" would also work. A partial configuration is written to `~/.claude/plugins/config/claude-for-legal/ai-governance-legal/CLAUDE.md`, with `[PENDING]` markers, which differ from `[PLACEHOLDER]`, on unanswered fields and this comment at the top:

```
<!-- SETUP PAUSED AT: [section name] — run /ai-governance-legal:cold-start-interview to resume -->
```

**The return.** When she reruns the command, the scripted greeting is: "Welcome back. You paused at [section]. Your earlier answers are saved. Pick up where we left off, or start over?" Answered questions are not repeated.